Revoke API Key is the Claude API endpoint that turns an organization's API key off for good:

```
POST /v1/organizations/api_keys/{api_key_id}/revoke
```

Revocation can't be undone. This is the difference from Disable API Key, which also turns a key off but only until it is enabled again through the Enable API Key endpoint.